`cma-values.yaml` stands for an environment's sandbox values file in the Helm command that brings sandboxes back during a Kubernetes database restore of self-hosted Claude Managed Agents. Start any workers that you stopped, then run this from the old archive's top directory:

```bash
helm upgrade cma kubernetes/chart --namespace cma -f cma-values.yaml --wait
```

Repeat it for every environment, using that environment's Helm release name, namespace and values file. Deploying the sandbox chart restarts the dispatcher. It also permanently deletes the `/workspace` files of sessions created since the backup, even with idle cleanup off.